**Resetting context in Claude Code**

As you work with Claude Code, the conversation builds up a history of your requests and Claude's replies, and that history serves as context. When you want to reset the context, you remove the conversation history. Claude Code provides a command for this, which you type in the terminal session where it is running:

```
/clear
```